A credential argument, such as `api_key` in the Python `anthropic` SDK v2 or `apiKey` in the TypeScript `@anthropic-ai/sdk` v1, becomes the Claude API client's only credential. The client does not search environment variables or files on disk for a second one.

```python
client = Anthropic(api_key=key)
```

This client authenticates with `key` even if `ANTHROPIC_AUTH_TOKEN` is set or a profile exists on disk. Python v1 behaved the same way, so Python code sees no change on this point.